**`continue: true` in the TypeScript Claude Agent SDK**

`continue: true` is an option on `query()` in the TypeScript Claude Agent SDK. When it is set, the SDK looks for the most recent session (the stored conversation history of an agent run) in the current directory and resumes it, so the application never tracks a session ID. The option has to be passed on each subsequent `query()` call of a multi-turn conversation. TypeScript relies on it because it has no session-holding client object comparable to Python's `ClaudeSDKClient`.

```typescript
query({
  prompt: "Now refactor it to use JWT",
  options: { continue: true }
})
```